Ten thousand bytes of UTF-8 is the most instruction text that a Claude Tag Bundle accepts through the API, and one byte more gets a `400`. A character count is the wrong measure for this ceiling. Text that is accepted overwrites the previous instructions untrimmed. The request that applies these rules is Update Bundle in the beta Claude Tag API (Claude Enterprise organizations only), and the field is `instructions`, which C# and Go spell `Instructions`.